Halfway through a staging rollout, an on-call engineer's laptop lost power. The next morning she cannot remember which step had finished or whether it is safe to continue.

The Workflow Recovery pattern covers interrupted runs like this one. It appears in the advanced-workflows reference of the command-development skill, which belongs to the plugin-dev plugin in Anthropic's claude-plugins-official repository. A Claude Code resume command with `allowed-tools: Read` loads the `.local.md` file where the workflow stored its state:

```markdown
---
description: Resume deployment workflow
allowed-tools: Read
---

State file: @.claude/plugin-name-workflow.local.md

**Recovery options:**
1. Resume from last step
2. Restart from beginning
3. Abort and clean up
```

Before offering those choices, the template displays the start timestamp, the environment and the last completed step. It then asks "Which would you like? (1/2/3)", leaving the decision to the engineer once she has seen where the run stopped.